# The policy-lookup skill in Anthropic's human-resources plugin

Anthropic's GitHub repository anthropics/knowledge-work-plugins contains a human-resources plugin, a people operations plugin designed primarily for Cowork, Anthropic's agentic desktop application, which also works in Claude Code. One of its skills, policy-lookup, finds company policies and explains them in plain language. It answers employee questions about policies, benefits and procedures, and it draws on one of two kinds of material: knowledge bases that have been connected, or handbook content that the user supplies.

There are two ways to reach the skill. The explicit route is the slash command:

```
/policy-lookup $ARGUMENTS
```

Here `$ARGUMENTS` stands for a policy topic, such as PTO (paid time off), benefits, travel or expenses. The other route is an ordinary question. The skill's description names trigger phrases like "what's our PTO policy", "can I work remotely from another country" and "how do expenses work", and it extends to any plain-language question about benefits, travel, leave or handbook rules.

No connected tool is required. The standalone mode, which the skill marks as always working, lets a person ask any policy question in everyday words or paste in the employee handbook for Claude to search. The stated result is a clear answer free of jargon.

The skill sorts the questions it commonly handles into seven areas: PTO and Leave, Benefits, Compensation, Remote Work, Travel, Conduct and Growth. The three sample trigger phrases touch several of them: PTO belongs to PTO and Leave, working from another country to Remote Work, and expenses appear under both Compensation and Travel.